**`resources:` holding a GitHub repository (Claude Managed Agents, Ruby SDK)**

The `resources:` argument of `client.beta.sessions.create` lists what is mounted in a new Claude Managed Agents session (beta). An entry whose `type` is `"github_repository"` mounts a repository: `url` gives its GitHub address, `mount_path` the location where it is mounted, and `authorization_token` the GitHub token for it. The agent referenced by `agent.id` must already exist when the session is created.

```ruby
session = client.beta.sessions.create(
  agent: agent.id,
  environment_id: environment.id,
  async_tools: {type: "enabled"},
  resources: [
    {
      type: "github_repository",
      url: "https://github.com/org/repo",
      mount_path: "/workspace/repo",
      authorization_token: "ghp_your_github_token"
    }
  ]
)
```